**Q: Designing a table to track our Claude-enabled Slack channels. Is Slack's channel ID enough to save for later updates?**

Save the API's `id` as well. In the Claude Tag API (beta, Claude Enterprise organizations only), which configures Claude in Slack, a channel object has the type `slack_channel` and an `id` that starts with `slch_`. Here is an excerpt:

```json
{
  "type": "slack_channel",
  "id": "slch_011CZkZmRt4vNq8sHbYw2KdX",
  "slack": {
    "workspace_id": "T01ABCD2EFG",
    "channel_id": "C05HJKL6MNP"
  }
}
```

When you change Claude Tag settings, send the `slch_` value. Slack's `channel_id` is what you supply when first setting the channel up, but it isn't the identifier to use for settings changes.